**`worktree.symlinkDirectories` (Claude Code setting)**

`worktree.symlinkDirectories` symlinks directories from the main repository into the git worktrees created by the `--worktree` flag, the `EnterWorktree` tool, isolated subagents, and background sessions. Its purpose is to avoid duplicating large directories on disk. The value is an array of strings, each a directory path relative to the repository root. When the key is unset, which is the default, Claude Code symlinks no directories.

```json
{
  "worktree": {
    "symlinkDirectories": ["node_modules", ".cache"]
  }
}
```